A plugin author may want to know when Claude Code picks up the components that a plugin defines. The timing is tied to startup rather than being an ongoing process. The plugin-structure skill in Anthropic's `claude-plugins-official` repository states this in a timing note in its `component-patterns.md` reference: "Component registration happens during Claude Code initialization, not continuously."